**Q: For the AI Integration use case in the Zoom plugin, the Meeting SDK is the main skill, right? I assumed everything goes through a bot.**

No, the primary skill is `rtms`. The AI Integration guide in the Zoom plugin, which sits in the partner-built folder of Anthropic's knowledge-work-plugins repository, lists two skills as needed. It marks `rtms` as the primary one and describes its job as real-time media access. The second is `zoom-meeting-sdk` (Linux), which the guide lists for meeting bots.

So the Meeting SDK skill does appear, specifically in its Linux form and for the bot case, but `rtms` is the one the guide puts first for building real-time AI features on Zoom meetings.